Priya has written her first Model Context Protocol (MCP) server, a small program that exposes her bakery's order book as tools. To check whether it works, she has been typing raw JSON messages into a throwaway script and squinting at whatever comes back.

The MCP Inspector is meant to replace that script. It is the reference developer tool for testing and debugging MCP servers. Priya needs only one npm package, `@modelcontextprotocol/inspector`, because it puts three clients behind a single binary: a Web client for the browser, a CLI client for scripts, and a TUI client for interactive work in the terminal.

```bash
npx @modelcontextprotocol/inspector         # Web, the default
npx @modelcontextprotocol/inspector --cli   # CLI
npx @modelcontextprotocol/inspector --tui   # TUI
```

It runs through `npx` with no installation and needs Node.js 22.23.4+, 24.22.1+ or 26.12.1+.